After a first full read of its Claude Academy enrollments (members' records in courses), a Claude Enterprise organization can ask the Admin API for just the changes. The job remembers the largest `updated_at` value it has seen, such as `"2026-10-08T18:04:10.250000Z"`, and filters the next request by it. Anthropic's Python SDK takes that value as `updated_at_gte`:

```python
client = anthropic.Anthropic()

enrollments = client.organization.academy.enrollments.list(
    updated_at_gte="2026-10-08T18:04:10.250000Z",
    order_by="updated_at",
    order="asc",
    limit=1000,
)
```